A presentation designer at a bank inherits a market definition slide on which the left box has visibly bigger text than the right. She needs to know which boxes have to agree. According to the formatting standards of the Pitch Agent plugin's pitch-deck skill (Anthropic's anthropics/financial-services repository), all text boxes at the same hierarchy level should use identical font sizes.

The pairings are spelled out. "Segments Included" content matches "Segments Excluded" content, and "Definition" content matches "Scope Rationale" content. Left column bullets match right column bullets. All label boxes match each other, as do all section headers. One exception exists: sub-bullets or secondary text may use a smaller font than primary bullets, but this must be consistent across all boxes. Her two columns therefore need one size, and any smaller sub-bullet size has to repeat in every box.